**Why did MCP need a proposal for something people were already doing?**

*Passing OpenTelemetry trace context in `_meta` was in use before SEP-414. What was the point of writing it up?*

The practice was documented elsewhere, but not as part of the Model Context Protocol (MCP) specification, and SEP-414 (created 2025-04-25) was written to close that gap. Documenting it enables interoperability across existing and new implementations. It also heads off differing interpretations, such as namespacing the key as `io.modelcontextprotocol.traceparent`, which will break traces and log correlation. Finally, SEPs that depend on the pattern can be completed, and so can SDKs both inside and outside the MCP organization; SEP-414 mentions Logfire and ToolHive as examples.